**Q: I scaled stiffness as t³ from `wall_thickness` rather than running a simulation. I believe the trade-study-report skill counts that as its own category, not analysis and not opinion. Is that right?**

That's right. The trade-study-report skill in the Claude for Manufacturing plugin uses that very calculation as its example of an estimate, a score computed from model values by a stated formula. The skill holds that an estimate "is neither analysis nor opinion." Claude is told to label the cell `estimate`, print the formula and its inputs beside it, and never let it be read as either. The other two labels are `analysis`, for results from simulation, test or the variant manifest's `analysis_results`, and `judgment`, for a person's rating.